Curation is Step 3 of the per-section cycle in the doc-coauthoring skill, Anthropic's document-writing workflow for Claude in the anthropics/skills repository. After brainstorming a numbered list of possible content, Claude asks which points should be kept, removed or combined. It requests brief justifications, which help it learn the user's priorities for the next sections. Example replies it provides include "Keep 1,4,7,9", "Remove 3 (duplicates 1)" and "Combine 11 and 12".